**Reporting a bug when Claude Code's feedback dialog is turned off**

You can still report a Claude Code bug after `/feedback` replies that it is disabled by your organization's policy, but the alternative route is public. Before you submit, strip the report of your code, your transcripts and any other confidential material, since everything posted is visible to anyone. The place to file it is the GitHub issues page, https://github.com/anthropics/claude-code/issues.